`created_at` does not tell you when an Access Transparency event becomes readable. On `anthropic_access` and `cmek_preserve` events in the Claude Platform Compliance API Activity Feed, it marks when Anthropic recorded the event. Visibility usually follows shortly, but these two types are exempt from the feed's usual 1-minute indexing lag and can appear up to 2 business days after that timestamp. A job that polls with `created_at.gte` and `created_at.lt` should overlap consecutive windows by at least 2 business days so that a late-indexed event is not dropped.